Some questions sent to a firewall-rule explainer are trivial and others need careful reasoning. Its developer, at a verified organization, has begun writing a small classifier that guesses the difficulty of each question and flips reasoning on or off before calling Claude Mythos 5.1.

An on/off switch doesn't match how this model works. Thinking on Claude Mythos 5.1 is listed as "Adaptive (always on)". With adaptive thinking, the model itself decides how much to think, which is the judgment the classifier was meant to make.

The developer's control is the effort parameter, which steers how much thinking the model does. On the Claude API, effort defaults to `high` for Claude Mythos 5.1 (`claude-mythos-5-1`), so a request that leaves the parameter unset runs at `high`. If the product needs different behavior for some questions, the effort value is the thing to change.